**On Claude Opus 4.5 I turned on fine-grained tool streaming with a header. Is that still how it's done for Claude Opus 5.6?**

The recommended approach has moved from the header to the tool definition. When migrating to Claude Opus 5.6 from Claude Opus 4.5 or Claude Opus 4.1, take out the `fine-grained-tool-streaming-2025-05-14` beta header. In its place, set `eager_input_streaming: true` on your user-defined tools.

The setting is per tool, so add it to each user-defined tool that needs fine-grained streaming. If that header was the last beta feature in a request, you can then send the request through the SDK's standard Messages method.